The sample size guidance in the audit-support skill of Anthropic's finance plugin ties the number of items tested in a SOX control test to how often the control operates and to its risk level, listed here as low, moderate and high. Annual controls (expected population 1) get 1, 1 and 1. Quarterly controls (population 4) get 2, 2 and 3. Monthly controls (population 12) get 2, 3 and 4. Weekly controls (population 52) get 5, 8 and 15. The skill states that it does not provide audit or legal advice.